Two colleagues at an animation studio disagree over lunch. One says that connecting Claude to their private shot-tracking server is a released feature. The other read that it is still a preview. The server uses the Model Context Protocol (MCP) and has no public endpoint.

Each of them is right about one product. The feature is MCP tunnels, which give Claude a path to a private MCP server, and its status depends on where it is used. In Claude Enterprise, where the studio's members work in claude.ai, MCP tunnels are available, and access comes from asking the Anthropic account team. On Claude Platform, where a pipeline developer would build an app or agent with the Messages API or Managed Agents, MCP tunnels are in research preview, and the developer requests access to that preview. The studio should decide which product will use the shot tracker before describing the status in a plan.